**Telling generator output from hand-written code in the Anthropic TypeScript SDK**

A contributor who needs to know who wrote a file in the Anthropic TypeScript SDK can go by its path. For the platform packages in `packages/`, the generator produces the `src/` directory, the `package.json`, the build files and most of the tests. Four directories are out of the generator's reach entirely, because people write them: `examples/`, `src/tools/`, `src/helpers/` and `src/lib/`. The file `src/resources/beta/messages/messages.ts` contains three hand-written methods, `toolRunner()`, `parse()` and `stream()`. These boundaries are recorded in the CLAUDE.md of anthropics/anthropic-sdk-typescript.